**What is the Cube Software listing in the Claude marketplace for?**

Cube Software is a listing in the Claude marketplace on claude.com. Its purpose is to bring financial context from Cube, a finance planning platform, into Claude. Once it is added, users can analyze performance, model scenarios and move decisions into action from within Claude. On access, the listing makes one specific promise: a user's Cube permissions are enforced on every request. Claude's work with Cube data is therefore subject to the permissions that the user holds in Cube. The connection itself is made through the Cube MCP server.